`JsonSchema`, from the `schemars` crate, is one of two derives that a struct needs for structured outputs in the Claude Rust SDK; the other is `Deserialize` from `serde`. Structured outputs make Claude answer in JSON that follows a schema. Once the struct is named in `parse()`, the SDK transforms its schema, sends it as `output_config.format`, and places the deserialized value in `parsed_output`, which `?` unwraps.

```rust
use schemars::JsonSchema;
use serde::Deserialize;

#[derive(Debug, Deserialize, JsonSchema)]
struct ContactInfo {
    name: String,
    demo_requested: bool,
}

// inside an async fn returning anthropic::Result<()>
let response = client.messages().parse::<ContactInfo>(params).await?;
println!("{:?}", response.parsed_output?);
```